**A failed connection with no offer to log in**

Finance systems developer Mei sees her ledger server listed as failed in Claude Code. The server supports OAuth, so she expected a prompt to authenticate in the browser.

The cause is her `headersHelper`, the command that generates headers for this Model Context Protocol (MCP) server:

```json
"headersHelper": "echo '{\"Authorization\": \"Bearer '\"$(get-token)\"'\"}'"
```

When a helper's output includes an `Authorization` header, Claude Code uses that credential as the server's authentication and doesn't fall back to OAuth. If the server rejects the credential while connecting, Claude Code reports the connection as failed rather than marking the server as needing authentication.

The repair therefore belongs in the helper. Mei fixes the credential that her `get-token` command returns, then reconnects the server from `/mcp`, which re-runs the helper.